**`meetings` and `meeting` queries in the Zoom GraphQL API**

`meetings(first: 50)` lists a user's meetings when it is nested under `user(id: $userId)`, in the beta Zoom GraphQL API examples from the partner-built Zoom plugin in Anthropic's knowledge-work-plugins repository:

```graphql
query ListMeetings($userId: ID!) {
  user(id: $userId) {
    meetings(first: 50) {
      edges {
        node {
          id
          topic
          type
          startTime
          duration
          timezone
          joinUrl
        }
      }
    }
  }
}
```

A second query, `meeting(id: $meetingId)`, returns one meeting's details together with its `host` and its `participants`, each with `name`, `email`, `joinTime` and `leaveTime`, in one request.